GitHub Actions is an option for running Claude inside a team's own workflows. It serves custom automation beyond Code Review for Claude Code, the Team and Enterprise plan feature that analyzes GitHub pull requests and posts findings as inline comments. Code Review handles the pull request review itself, while a GitHub Actions workflow covers automation that the team defines.